Deploying agents, sandboxes, jobs and MCP servers from a command line, and managing Blaxel resources there, is done through a command-line interface called `bl`. That tool does not have to be installed in advance, because the skill that uses it will install the Blaxel CLI when it is missing. In the Blaxel plugin for Claude, this skill is named blaxel-cli.